**Naming a model to consult instead of an agent to call**

Letting an agent ask for guidance in Claude Managed Agents (beta) doesn't involve creating or listing other agents. You supply a model name, such as `claude-opus-5-6`, and that name is mandatory any time the setting is sent as enabled. The setting is `advisor`, written as `"advisor": {"type": "enabled", "model": "claude-opus-5-6"}` and placed in the same `multiagent` block, of type `multiagent_20261001`, that holds `workflows` (dynamic workflows) and `subagents` (delegation). Amazon Bedrock offers neither advisor models nor that block type.